World Monitor is a plugin listed in the Claude marketplace on claude.com. Its listing describes what it offers as "Source-backed global intelligence in Claude," meaning information about world events that stays tied to the sources it came from. The plugin gets this data from the World Monitor MCP server, which is the backend that the listing names as the origin of the material Claude uses when the plugin is in place.